Intralinks DealCentre AI is an entry on the Claude marketplace, found at claude.com/marketplace/plugins/intralinks-dealcentre-ai. It is an MCP (Model Context Protocol) server, and its marketplace tagline reads "AI-powered access to DealCentre AI data rooms for M&A due diligence." Once added to Claude, the server links Claude directly to the deals that belong to the user, so that work on a mergers and acquisitions data room can happen through Claude.